# Design note: the early end of the built-in safety check for Code sessions

**Background.** In Claude Desktop on an LLM gateway, the model provider reviews Auto mode actions by default. Until February 16, 2027, Claude Code's built-in safety check can take over, with a card or notice, on three triggers:

1. No result comes back.
2. The provider answers that it doesn't run the review or has turned it off.
3. The request gets `400`, `403`, `422`, or a `500` or `502` lacking a `request-id` response header, and then succeeds when resent without asking for the review.

**The early end.** Where a gateway forwards requests to the Claude API, Anthropic can end the built-in check ahead of that date for the organization's Code sessions. The check then stops taking over in Code when no result comes back or when the gateway or provider refuses the request for the review. Code asks the user to approve actions that need a review, or refuses them. The same applies where **Server-side Auto mode checks** is off.

**What the early end leaves alone.** Tasks and scheduled tasks in the Claude tab are unaffected. So are sessions on the second trigger, where the provider says it doesn't run the review or has switched it off.

**Comparison with the general end.** After the check ends for all organizations, a Code session in Claude Desktop 19.9903.1 or later that would have switched over, including one on an SSH host, shows a notice beginning `Auto mode can't check actions in this session`. It then waits for the user's answer on each action that needs a review. If Auto mode block rules are set, it refuses those actions, since applying the rules requires a safety check.